**The narrow bridge and the open field**

An open field can be crossed by many routes, while a narrow bridge with cliffs needs specific guardrails. Anthropic's skill-creator guide, in the financial-services repository, uses this image of Claude exploring a path to explain how tightly a skill should direct the work: the field stands for high freedom and the bridge for low freedom. The author decides the level of specificity by looking at how fragile and how variable the task is. The guide names this principle "Set Appropriate Degrees of Freedom."